Which Opus model gives the smallest bill for a batched analysis of 10 million input tokens and 2 million output tokens? At $2.50 input and $12.50 output per million tokens, the Message Batches API rate for Claude Opus 5 and Claude Opus 4.5, 4.6, 4.7 and 4.8, the total is $50. At $2 input and $10 output per million, it drops to $40. That lower rate applies to Claude Opus 5.6 and Claude Opus 5.5.